Most days, a ski resort's lift-status agent runs without trouble. Occasionally a turn breaks after a tool call, and the logs give no hint that anything was thrown away. The developer carries Claude's reasoning forward with this line of Python:

```python
kept = [b for b in response.content if b.type == "thinking"]
```

The filter is the cause. When part of the reasoning is redacted for safety, the Claude API can return a block of another type, `redacted_thinking`, which has encrypted data and no text. It must be sent back like any thinking block. A check for the type `thinking` drops it without warning, and the turn breaks.

Returning the response's content unfiltered removes the problem:

```python
messages.append({"role": "assistant", "content": response.content})
```